`request_host` holds the connector's hostname in each `request completed` line of a Claude Enterprise MCP tunnel's `mcp-proxy` log, so it identifies the line for your test call. On that line, `status` is the response from your MCP server. A `200` or `202` at the time of the request means the tunnel works, and a `401` before sign-in is normal. If the call has no line or another status, find where the request failed.